Model Context Protocol (MCP), Anthropic's open framework for connecting agents to external tools, applications and data sources, also has a role in multi-agent systems. Anthropic's financial services guide to building autonomous AI agents says that MCP's "true power emerges when orchestrating multiple specialized agents into collaborative intelligence networks." In this arrangement, a financial institution can create a team of agents in which each member brings specific expertise.